Giving a Claude agent access to arXiv papers means packaging retrieval as a tool and stating when it applies. The Claude Cookbook's March 14, 2024 Python notebook on RAG (retrieval-augmented generation) agents, pinned to langchain 0.1.11, writes a function with the signature `def arxiv_search(query: str) -> str`. Its docstring names the intended uses: questions about AI, machine learning, data science, or other technical questions that arXiv papers may answer. The function becomes a LangChain tool through the `@tool` decorator, obtained with `from langchain.agents import tool`, and is collected for the agent in `tools = [arxiv_search]`.